**Does falling back to the lite builder lose the scores file?**

Switching from the full report viewer to the lite builder changes what the HTML shows in a `/claude-api hillclimb` run of the claude-api skill: `build-report.mjs` offers trend charts and per-round diffs, while `build-report-lite.mjs` offers a summary table and per-case rows. One output does not depend on that choice. Running either script on `.claude/hillclimb/<flow>/` writes `trajectory/scores.tsv`.